**Quick one: on Claude Tag attach and detach events, which ID is the Bundle and which is the channel?**

In the Activity Feed, `ccr_agent_proxy_profile_bound` records a Bundle being attached and `ccr_agent_proxy_profile_unbound` records one being detached. Both use the same two fields:

| Field | Holds |
| --- | --- |
| `profile_id` | The Bundle's `id` |
| `scope_id` | The agent ID (prefixed `cagt_`) of the Slack channel or workspace |

Note that the agent ID sits in `scope_id` here, although events such as `ccr_agent_created` put it in `agent_id`. If you attach a Bundle with the Claude Tag API (beta, Claude Enterprise organizations only), `ccr_agent_proxy_profile_bound` is the only event recorded.